Rosa maintains a plugin for her company's data engineers. She wants it to keep a few background watchers running during a session, and the list has grown long enough that she would like it out of the main manifest.

In a Claude Code plugin, these watchers are monitors: shell commands that Claude Code runs as persistent background processes. The manifest, `plugin.json`, declares them under `experimental.monitors`, which accepts two forms. One is a path to a `.json` file, and the other is the array of monitor entries written inline. Rosa can move her list into a file and point at it:

```json
{
  "experimental": {
    "monitors": "./config/watchers.json"
  }
}
```

She can also drop the key altogether. With `experimental.monitors` omitted, Claude Code loads `monitors/monitors.json` from the plugin if that file exists, so saving the list at that location needs no manifest entry.